**Adding a smaller checkout to an existing settings file**

Hana's API team only touches `packages/api` and `packages/shared`, yet every git worktree that Claude Code creates contains the whole monorepo. Their `.claude/settings.json` already blocks reads of build output, and she doesn't want to lose that rule.

The `worktree.sparsePaths` setting limits what a worktree checks out. She adds the `worktree` key beside the existing `permissions` key and does not replace the file:

```json .claude/settings.json
{
  "permissions": {
    "deny": ["Read(./**/dist/**/*)"]
  },
  "worktree": {
    "sparsePaths": [
      ".claude",
      "packages/api",
      "packages/shared"
    ]
  }
}
```

From then on, when Claude creates a worktree, it checks out `.claude/`, `packages/api/`, and `packages/shared/` instead of the full tree. Root-level files such as `package.json` come along too, and the listed paths are relative to the repository root.